**Budgeting an overnight run of grant applications**

A charitable foundation wants one-paragraph digests of 2,000 grant applications, and nobody needs them until morning. Half are 20,000 tokens long. The other half include appendices and reach 120,000 tokens.

The Batch API suits this job: it processes large volumes of requests asynchronously at a 50 percent discount on input and output tokens. With Claude Haiku 5.5, the batch price depends on prompt length (MTok means million tokens):

| Prompt length | Batch input | Batch output |
| --- | --- | --- |
| Up to 100,000 tokens | $0.05 / MTok | $0.25 / MTok |
| Over 100,000 tokens | $0.25 / MTok | $1.25 / MTok |

The 1,000 short applications total 20 MTok, or $1 of input. The 1,000 long ones total 120 MTok, or $30 of input, and their digests are billed at $1.25 / MTok rather than $0.25.